**Why list cost can exceed the cap in Claude Managed Agents**

A Claude Managed Agents session with async tools can finish with a list cost higher than its spending cap. Work already under way explains the overage: scripts that were open when the cap was hit can go on, along with their open calls, and approving a waiting call still causes it to run. New calls are what the cap blocks. Anyone who wants this limit must decide up front, because the `budget`, whose amount is in cents ("500" is $5), can only be added in the request that creates the session.